Claude Docs documents get their own listing in the Compliance API for Claude Enterprise organizations. List code artifacts returns each one with `artifact_type` set to `claude_docs`. On these entries the `versions` list is empty and `published_version_id` is `null`. A document's current text is fetched with this request:

```
GET /v1/compliance/apps/code/artifacts/{artifact_id}/content?multi_file_format=zip
```

Downloading Claude Docs through the Compliance API is in beta.